Caffeine, the AI app builder with a connector in the Claude marketplace, deploys every app a user builds onto the Internet Computer, abbreviated ICP. Caffeine's listing describes ICP as "a sovereign, serverless cloud that stays under your control." The listing presents this deployment target as the infrastructure layer, with Caffeine's app-building features sitting on top of it.